**How does the pdf skill turn rough guesses on a page image into accurate positions, and what if my machine has no `magick` command?**

It uses zoom refinement, a step that the pdf skill's FORMS.md in the anthropics/skills repository marks as "CRITICAL for accuracy". The step belongs to Approach B (Visual Estimation), the fallback for scanned or image-based forms. For each field, Claude crops a region around the estimated position with ImageMagick and examines the crop to get precise coordinates:

```bash
magick <page_image> -crop <width>x<height>+<x>+<y> +repage <crop_output.png>
```

If the `magick` command isn't available, the instruction is to try `convert` with the same arguments. For a "Name" field estimated around (100, 150), the example crop is:

```bash
magick images_dir/page_1.png -crop 300x80+50+120 +repage crops/name_field.png
```